A partnerships lead asks Claude for a briefing on a software vendor before a first meeting. The result has no part on CRM ownership and no scores, although a colleague's briefing last week had both. He asks whether something went wrong.

The missing parts are by design in the account-research skill of the Common Room plugin, in Anthropic's knowledge-work-plugins repository. Its output rule reads: "Every fact must come from a tool call. Include only sections Common Room returned data for; omit the rest."

His colleague's account had CRM fields and scores in Common Room, so those parts appeared. If this vendor's lookup returned neither, the skill tells Claude to leave them out. The lead gets a shorter briefing in which each statement traces back to something a tool call returned.